Five kinds of iOS app are sketched for developers working with the Zoom Video SDK: branded consultation rooms (concierge mobile sessions), moderated audience rooms (premium creator rooms), camera streaming to a reviewer (mobile field diagnostics), text support that moves to video (iOS-first support escalation), and cohort classes (training cohorts). The list comes from the file `high-level-scenarios.md`, titled iOS High-Level Scenarios, in the video-sdk skill of the Zoom plugin, a partner-built Claude plugin in Anthropic's knowledge-work-plugins repository on GitHub.